Holding yesterday's checkpoint, you may want evidence that today's Access Transparency transparency log (beta) extends it with nothing removed or changed. That evidence is a consistency proof, served by `GET /consistency` in the Compliance API. If you instead hold a single Access Transparency event and want evidence that it was committed, ask `GET /inclusion` for an inclusion proof. What makes either proof valid is that its hashes verify against a signed checkpoint, not that the endpoint returned it. Every such proof is also computable from the log's tiles of Merkle hashes.